**Q: So if we cut the price and the scope stays identical, Claude just says outright that we gave up margin?**

A: Yes. The `quote-build` skill in Anthropic's Claude for Manufacturing plugin puts it as "Margin concessions are shown, never absorbed." When a revision is a price drop with no change in scope, margin moved, and the quote's change record (its per-revision log) states that explicitly with the before and after. The skill warns against the temptation to present the lower price as though something in the cost had changed, when it did not. It gives two people who need the margin line visible. The estimator needs it to know how much room is left before the next round, and a manager needs it to know what the job is actually worth.